The canvas-design skill is a set of instructions for Claude kept at `skills/canvas-design/SKILL.md` in Anthropic's GitHub repository anthropics/skills. A skill is a folder of instructions, scripts and resources that Claude loads dynamically for a specialized task. This one is for creating beautiful visual art in .png and .pdf documents using design philosophy. According to its description, it should be used when the user asks to create a poster, piece of art, design, or other static piece.